**Walking through a conversation sent by Inference hooks**

To inspect a conversation, an AI security server (the service returning allow or deny verdicts for Inference hooks, a Claude Enterprise-only feature) loops over turns and then over the blocks inside each turn. There are two roles, `user` and `assistant`. Tool output has no role of its own: as in the public Messages API, it is filed under `user`. Within a turn, branch on each block's `type` to separate written text (`text`, with its `text` field), tool calls (`tool_use`), tool output (`tool_result`), and attached files (`attachment`). The turns are the entries of `messages`, and their blocks are in `content`.